# Code review: a cleanup script for Claude Code background sessions

A teammate submitted this script for background sessions, the Claude Code conversations listed in agent view (`claude agents`, research preview). The team runs v2.1.216.

```bash
# Bounce a session that was backgrounded with /background
kill "$SESSION_PID"

# Remove a finished session and its worktree directory
claude rm "$DONE_ID"

# Reopen a stopped session
claude attach "$STOPPED_ID"
```

**On `kill`:** This doesn't bounce the session. v2.1.211 changed what happens when the process of a `←` or `/background` session is ended from outside Claude Code: the session was marked stopped instead of being restarted by the supervisor. A stop already recorded on disk was honored too, unless a reply you sent was still awaiting delivery.

**On `claude rm`, timing:** No change is needed. v2.1.214 allowed removal of a completed session after the background service has gone idle, which had always been refused before.

**On `claude rm`, the directory:** The comment overpromises. v2.1.216 made sessions deletable when their worktree directory belongs to no git repository, and a directory that was already gone cleared at once. But `claude rm` kept such a directory whenever files remained. The double-press of `Ctrl+X` in agent view removed it with its files, running the `WorktreeRemove` hook if a hook created it, unless another session's records named it as well.

**On our multi-repo folder:** It isn't a git repository. For sessions dispatched there that then entered a worktree belonging to a git repository, v2.1.214 enabled deletion from agent view by resolving cleanup from the worktree.

**On `claude attach`:** Expect a possible refusal. If the session was backgrounded from another conversation before its first response finished, v2.1.211 answered `This session has no saved transcript` instead of starting a blank conversation under that ID. Agent view showed the refusal in its footer.